A hard deadline on raw-HTTP polling of Claude Managed Agents events cannot be delegated to the HTTP library. In Python, each arriving byte restarts the read timeouts of `requests` (`timeout=(c, r)`) and `httpx` (`httpx.Timeout(n)`), because they apply per chunk, and a slow trickle may therefore hold the client indefinitely. The loop itself should watch the clock and bail out explicitly, using `time.monotonic()`:

```python
import time

deadline = time.monotonic() + limit
while True:
    if time.monotonic() > deadline:
        break
    ...  # next poll
```